While debugging, an engineer at an elevator-maintenance software firm reruns her script over and over to fetch Anthropic's file of qualifying companies. The sixth run within a minute fails with a 429 error.

An organization can download the zero data retention (ZDR) eligibility list up to five times a minute. Past that, the Claude API returns 429, and the fix is a 60-second wait. One download per version is enough. In the Python SDK, she passes the version's `id`:

```python
client = anthropic.Anthropic()

file = client.beta.user_profiles.eligibility_lists.download(
    "elst_011CZkZEw1jJdr7oATSiWoB2"
)

file.write_to_file("eligibility_list.csv")
```

Before using `eligibility_list.csv`, she compares its size and SHA-256 hash with the `size_bytes` and `sha256` values returned when she found the version. A difference in either one means downloading the whole file again. This beta request (`platform-efs-attestation-2026-11-05`, sent by the SDK) works only on the Claude API.